Re-adding an install to a Claude Enterprise MCP tunnel, after it was removed to free a certificate authority (CA) slot, means adding the cluster or adding each host again. A revoked CA must not be reused for it. Hosts that have no first host left follow a longer path: get new tokens first, then set up a Docker Compose host with the same tunnel and routes, leaving out the **Create a tunnel and its tokens** step.